**Q: New here, so maybe this is obvious. How does the agent in Claude Managed Agents even find out that a memory store exists and where its files are?**

The platform tells it. A memory store (beta) is a collection of text documents that gets mounted as a directory in the session's sandbox when you attach it. For each mount, a descriptive note is added to the system prompt automatically, and that note points the agent to the right place. You don't write it yourself.

The agent still needs the agent toolset, enabled at agent creation, to read and write those files. Amazon Bedrock works differently: there the agent accesses a store through memory tools run by the service rather than through a sandbox directory.